**Why a string isn't the shape for an image turn**

A greeting such as `"Hello, Claude"` fits in a plain string, but a user turn with a picture has two parts: the image and the question about it. The Claude Messages API expresses them as separate blocks in a list, assigned to `content`. With the Python SDK and `claude-opus-5-6`:

```python
import anthropic

image_url = "https://platform.claude.com/docs/images/vision-example.jpg"
blocks = [
    {"type": "image", "source": {"type": "url", "url": image_url}},
    {"type": "text", "text": "What is in the above image?"},
]
message = anthropic.Anthropic().messages.create(
    model="claude-opus-5-6",
    max_tokens=1024,
    messages=[{"role": "user", "content": blocks}],
)
```

The method that sends it is the ordinary `messages.create`.